**App tools in MCP Apps**

An app tool is a tool that a developer registers inside an MCP App, which is an interactive UI that an MCP server adds to Claude. With an app tool, Claude can change what the MCP App shows while a user has it open. In a shopping list app, for instance, the user asks Claude to add milk, and milk appears in the list on screen. App tools are meant for developers whose MCP App already renders in Claude. They aren't available in every organization or in every conversation.